A language-tutoring service has a backend that sends student messages to Claude, measures prompt length beforehand, and fills a settings menu with the available models. Its AWS role was granted only the permission for sending messages, and the team wonders what the length check and the menu require.

Claude Platform on AWS assigns each of these routes its own IAM action under the `aws-external-anthropic` prefix:

| Task | Route | Action |
| --- | --- | --- |
| Send a message | `POST /v1/messages` | `CreateInference` |
| Count tokens | `POST /v1/messages/count_tokens` | `CountTokens` |
| List models | `GET /v1/models` | `ListModels` |
| Read one model | `GET /v1/models/{id}` | `GetModel` |

Although token counting sits under the `/v1/messages` path, it is authorized by `CountTokens`. The tutoring backend therefore needs `CreateInference`, `CountTokens` and `ListModels`, plus `GetModel` if it looks up a single model by ID.